Priya leads a small mobile app team and spends part of each morning clicking through screens to keep the team's two-week plan in order. She wonders whether she could simply tell an AI assistant what she wants in ordinary sentences.

If her team plans its work in Zoho Sprints, there is a connector for it in the Claude marketplace on claude.com. The listing, titled Zoho Sprints, says the "Zoho Sprints MCP Server lets AI assistants manage agile projects, sprints, and work items using natural language." It also names development workflows among the things an assistant can manage this way. Natural language here means Priya states her request in plain words.

To get started, she opens the Zoho Sprints listing in the Claude marketplace and selects its "Add to Claude" link.